**How do I port a crontab line to a Claude agent schedule?**

*Old-school sysadmin here. My line is `0 20 * * 5`, meant as New York time.*

In a Claude Managed Agents scheduled deployment (beta, `managed-agents-2026-04-01`), wrap it in a `schedule` object:

```json
{"type": "cron", "expression": "0 20 * * 5", "timezone": "America/New_York"}
```

`expression` is standard POSIX cron (`minute hour day-of-month month day-of-week`), and `timezone` is an IANA name. One minute is the finest granularity available. Matching follows the local wall clock, so this fires Fridays at 8 PM New York time under both EST and EDT. Around daylight saving changes, local times that don't exist are skipped and repeated times fire twice, so avoid 1-3AM local or use UTC when that matters.